**For a vendor review I have to fill in two boxes on Claude's text editor tool: release status per platform, and zero data retention. What do I write?**

For status, write "stable" for every supported platform:

- Claude API
- Amazon Bedrock
- Amazon Bedrock (bedrock-runtime)
- Claude Platform on AWS
- Claude Models on Google Cloud (Anthropic managed)
- Claude Models on Google Cloud (Google managed)
- Microsoft Foundry

For zero data retention (ZDR), write "eligible", and include the caveat that restrictions apply to Covered Models. An unqualified yes would leave that exception out. It's also accurate to note that the text editor tool is client-side and runs in your own environment.